Refusals and fallback pricing applies one set of billing rules on every platform, covering which declined Claude requests are charged. It is marked stable on seven platform entries: the Claude API, Claude Platform on AWS, Amazon Bedrock, Amazon Bedrock (bedrock-runtime), Microsoft Foundry, Claude Models on Google Cloud (Anthropic managed) and Claude Models on Google Cloud (Google managed). The billed categories can change, but the rules are not specific to any one platform.